A solar installer has a small agent that sizes panel arrays, a proposal agent that includes it in its list of agents, and a weekly job that starts the proposal agent on a timer. The developer upgrades the sizing agent's model and marks the ticket done. The weekly proposals still use the old model for sizing.

In Claude Managed Agents (beta), the update produced a new agent version, and three kinds of references hold on to the old one: version pins, scheduled deployments, and agents that list the updated agent. Each has to be moved to the new version.

The work cascades. Updating the proposal agent so that its list references the new sizing version gives the proposal agent a new version as well. The developer then repeats the step for it, moving the weekly scheduled deployment and any version pin to the proposal agent's new version.